**Veteran support engineer here. What does Claude take off my agents' plates, concretely?**

Two kinds of load stand out. The first is repetition: Claude is efficient at handling large numbers of similar questions, so when your queue has a high volume of repetitive queries, human agents are freed for the more complex issues. The second is research. Claude can quickly retrieve information from vast knowledge bases, process it and combine it into an answer, while a human agent might need time to look things up or consult several sources. Anthropic lists both situations as indicators that an LLM such as Claude should automate part of a customer support process.